A traveler who knows where they are going, what they can spend, when they will travel or which local attraction they want to be near can use any of those as a way to search for a hotel in Claude. Destination, budget, travel dates and local attractions are among the search criteria of the Wyndham Hotels and Resorts plugin, whose marketplace listing promises "personalized recommendations tailored to your needs."